**Q: When tagging notes under the synthesize-research method, should I use lots of labels or keep the list short? And what happens to the labels afterward?**

Use plenty. In the thematic analysis method of the synthesize-research skill, from Anthropic's product-management plugin, these labels are called codes. Initial coding means going through the data systematically and tagging each observation, quote or data point with descriptive codes. The skill's advice is: "Be generous with codes — it is easier to merge than to split later."

In the next step, theme development, related codes are grouped into candidate themes. A theme captures something important about the data in relation to the research question.